**Runners learn the new CA before the proxy uses it**

Oluwaseun manages a fleet of runners that host Claude Code sessions. He has fresh certificate files ready for the proxy they connect to, and he planned to restart the proxy tonight and update the runners tomorrow.

Claude Code's self-hosted Agent Proxy needs trust established first. The rule covers both of its certificate authorities (CAs), the serving CA and the interception CA.

Oluwaseun adds the new CA beside the old one on every runner and checks its fingerprint. Then, before he restarts the proxy with the new files, he replaces the running runners so that each runner starts with both CAs. Replacing a running runner interrupts its sessions, so he warns the developers who use them. The proxy restart with the new files comes after every runner trusts the new CA.